Three enforcement actions and two settlements came out in one week, and a product counsel at a retailer has time to read only the ones that bear on his company. The reg-feed-watcher skill in the regulatory-legal plugin of Anthropic's claude-for-legal repository sorts these two item types by different tests.

For an enforcement action, the test is how close it comes to the user's business. An action that matches his sector is material. One that matches a related practice is review-worthy. An action matching neither is FYI or skipped.

Settlements depend on their character. A novel theory or a big number makes a settlement review-worthy, and a routine settlement is skipped. If one of his two settlements rests on a novel theory and the other is routine, only the first is flagged for review.